Having Claude run recurring work on a schedule was the topic of a 60-minute live session that Anthropic planned together with Andela, its partner. The slot was 10:00–11:00 AM PT on Dec 22, 2026, and the plan placed a live Q&A after the session. Anthropic gave the event the title "Scheduled tasks: hand Claude the work you repeat every week".